**My remote MCP server rejects the connection from Claude Code. Where's the actual error? Separately, how do I find out why a managed marketplace isn't updating?**

Claude Code 2.1.329 added a row for each problem. For the server, run `/mcp` and open that server's page. A row labeled "Server message" shows the JSON-RPC error message from a remote HTTP MCP server that refuses the connection.

For the marketplace, run `/status` and look for the "Marketplace auto-update" row. It names the managed marketplaces that receive no automatic updates and gives the reason.